**The designer who built our main design system left the company months ago. Who owns it once it moves from standalone Claude Design to Claude?**

Your organization's Primary Owner does. Normally, a design system that moves from standalone Claude Design (claude.ai/design) to Claude keeps the same owner, along with the people it's shared with. When that owner is no longer in the organization, ownership passes to the Primary Owner. Be careful afterward: if the artifact of a moved design system is deleted in Claude and its owner has left the organization, the design system can't be moved again.